**Agents, tools, sessions: Claude Managed Agents uses the same vocabulary as the Claude Agent SDK. So what actually differs between them?**

The place where the work executes. With the Claude Agent SDK, the agent runs inside a process that you operate. With Claude Managed Agents, a beta feature that uses the `managed-agents-2026-04-01` beta header, it runs in Anthropic's infrastructure. The three concepts you already know carry over, so you aren't learning a new mental model. Most of the porting effort is translation: you take each SDK configuration object and find its API-side counterpart. For example, `ClaudeAgentOptions` becomes a stored agent, and `ClaudeSDKClient` becomes a session. On Amazon Bedrock, some of the migration guidance doesn't apply as written, so check the Bedrock-specific Managed Agents guidance first.